**We front Claude with an internal gateway that checks a token. After upgrading our C# and Go services, setting both key and token errors out. Is this setup dead?**

It still works, with the key moved to a header. Keep the gateway token as the client's one credential and add `X-Api-Key` yourself. In the C# SDK v13, keep `AuthToken` and set `X-Api-Key` with `ExtraHeaders`. In the Go SDK v2, keep `option.WithAuthToken` and add `option.WithHeader`:

```go
client := anthropic.NewClient(
	option.WithAuthToken(gatewayToken),
	option.WithHeader("X-Api-Key", apiKey),
)
```

The gateway has a job too: it must remove its `Authorization` header before forwarding the request, because the Claude API expects one credential for each request.